A landscaping franchise's access tool has a key that happily sets staff to the standard role in its Claude Enterprise (claude.ai) organization. The next feature should switch regional managers to permissions that come from the teams they belong to.

That arrangement is the `managed` organization role. A `managed` member's permissions are granted through the custom roles attached to the member's groups. Because of that link to groups, the Admin API requires the `write:rbac_groups` scope in addition to `write:members` before it assigns `managed`, on invite creation or on a role update. With an Enterprise Admin API key holding both scopes, the Python SDK call is:

```python
client = anthropic.Anthropic()

user = client.organization.users.update("user_01AbCdEfGhIjKlMnOpQrSt", role="managed")
```

Role updates return 400 if the organization's identity provider manages roles (advanced SSO or advanced SCIM provisioning), or if the member holds an administrative role.